An OAuth token for an MCP server that runs out at midnight UTC on April 15, 2026 can have that date stored with it in a Claude Managed Agents vault. Go code builds the moment with `time.Date` and wraps it in `anthropic.Time`. Creating the credential and rotating it later both use this wrapper, and the field that receives the result is `ExpiresAt`.

```go
create := &anthropic.BetaManagedAgentsMCPOAuthCreateParams{
    MCPServerURL: "https://mcp.slack.com/mcp",
    AccessToken:  "xoxp-...",
    ExpiresAt:    anthropic.Time(time.Date(2026, time.April, 15, 0, 0, 0, 0, time.UTC)),
}

update := &anthropic.BetaManagedAgentsMCPOAuthUpdateParams{
    AccessToken: anthropic.String("xoxp-new-..."),
    ExpiresAt:   anthropic.Time(time.Date(2026, time.May, 15, 0, 0, 0, 0, time.UTC)),
}
```